**Q: I assumed `DANGEROUSLY_BIND_ALL_INTERFACES=true` was all the MCP Inspector needed to be usable from any address. It's fine on localhost, but not on the server's IP. Is that a bug?**

That is the expected behavior. The variable permits the wildcard bind, the all-interfaces setup that containers use, and with it loopback access works straight away. Browsing to the MCP Inspector at a non-loopback address takes a second setting, `ALLOWED_ORIGINS`, which lists the browser origins to accept.

Setting it replaces the default list, so include the loopback origins you still want next to the new one:

```
ALLOWED_ORIGINS=http://localhost:6274,http://127.0.0.1:6274,http://192.168.1.50:6274
```

Authentication has to stay on once other people can reach the Inspector.